The Legal Productivity Plugin's example playbook template, which Anthropic provides for the `legal.local.md` settings file, records contract clauses in a recurring pattern. A clause gets a standard (or preferred) position, in most cases an acceptable range or alternative, and an escalation trigger, which lists terms that call for escalation. The template's liability entry shows all three parts:

```markdown
### Limitation of Liability
- Standard position: Mutual cap at 12 months of fees paid/payable
- Acceptable range: 6-24 months of fees
- Escalation trigger: Uncapped liability, consequential damages inclusion
```